**Q: I saw a Claude plugin for law school. Is it basically a tool that writes my briefs and essays for me?**

No. The plugin is called Law Student, and its listing in the Claude marketplace says it does its work "without ever writing it for you." According to that listing, Law Student drills students Socratically, meaning it teaches by asking questions. It also briefs cases, builds outlines, and runs bar prep sessions tuned to the student's jurisdiction. Beyond that, it grades IRAC practice (IRAC is the issue, rule, application, conclusion structure of legal analysis) and plans the study schedule.